**Reinstalling Claude Code to regenerate the host configuration**

Reinstalling Claude Code produces a fresh host configuration for its connection to the Claude in Chrome extension. A Windows user should try this when a startup crash affects the component that Claude Code sets up for Chrome on first enabling the integration. That component is the native messaging host, and its crashes on startup are a Windows-specific issue in Claude Code's Chrome integration.